**Same fix for every customer after a premature workspace archive?**

*Some of our Linked billing customers had refresh tokens and some didn't. The default workspace got archived early. Can I treat them as one batch?*

Treat them as two. In Linked billing (beta), the default workspace is where requests with customers' own access tokens run. If it was archived too soon, stop refreshing its customers immediately and choose a new default workspace. Then:

- **Customers who had a refresh token:** link each of them again, following the procedure for linking a customer again.
- **Customers without a refresh token:** have each approve again. That means the same approval as their first link, with their existing user profile and without unlinking them first.